Anthropic's guide "Building Effective AI Agents" explains what makes AI agents powerful by pointing to a combination of abilities. The first part is a capacity for autonomous reasoning and tool selection. The guide joins this with the ability to recover from errors and to maintain persistence toward the completion of a goal.